**Since I control the container when self-hosting, shouldn't vault secrets as env vars be even easier than on cloud?**

It works the other way around. With Claude Managed Agents, a vault `environment_variable` credential is substituted at Anthropic-managed egress, the outbound network path of a `cloud` environment. In a `self_hosted` environment that path is yours, which leaves Anthropic no place to swap in the secret. So these credentials are supported on `cloud` and not yet supported on `self_hosted`.

For a self-hosted session that needs authenticated access to something, you have two alternatives: use MCP credentials, or expose the call as a host-side custom tool. If the design depends specifically on vault `environment_variable` credentials, run those sessions in a `cloud` environment.